# Design note: choosing a server's reply to an MRTR retry

Our Model Context Protocol (MCP) server follows specification version 2026-07-28 and asks users for input through Multi Round-Trip Requests (MRTR). We return an `InputRequiredResult` listing our questions in `inputRequests`, and we place our working context in `requestState`, an opaque string that the client echoes back. This note records how we answer the retry.

**State comes first.** Between the two requests, `requestState` is in the client's hands. A compromised or malicious client might edit it to get past authorization checks, change how the server behaves or corrupt its logic, which is why validating request state is a MUST. We handle the value as attacker-controlled. Our state feeds business logic, one of the three uses (with authorization and resource access) for which integrity protection is mandatory. We chose HMAC, and AEAD would also serve. State that fails verification is rejected, as MRTR requires. We considered skipping protection, but that is allowed only where tampering could do no more than make the request fail, and ours could do more.

**Protocol errors return errors.** For malformed JSON, an invalid schema or an internal server error, we follow the SHOULD-level rule and send a JSON-RPC error response whose code and message fit the problem.

**Missing answers return questions.** Suppose we asked for a GitHub username and the retry arrives without it. Because we cannot process the request without that value, we send a new `InputRequiredResult` asking for it again. A server SHOULD do this rather than return an error when information from an earlier `InputRequests` is both missing and necessary.